**Invite lifetime in the Admin API**

An organization invite lasts 21 days and then expires. That period is fixed, and there is no setting to lengthen or shorten it. Invites are among the resources that the Admin API manages programmatically, for both Claude Console and Claude Enterprise organizations. In a Claude Console organization, inviting a member counts as a sensitive action, which by default accepts only an `org:admin` access token.